The terminal shows 403 again. A developer building a car-wash booking assistant has just signed in with the `ant` CLI to invite a teammate, but the shell profile still exports an old key from earlier experiments.

For sensitive actions in the Admin API, the place to look is the response's `error.details.error_code`. A 403 whose code is `api_key_sensitive_actions_disabled` means that the request carried an API key. By default, no type of API key can perform sensitive actions in a Claude Console organization; they call for an access token with the `org:admin` scope.

Having a token available is not enough. When both a token and `ANTHROPIC_API_KEY` are set, the SDK and the `ant` CLI send the key. Clearing the variable fixes that:

```bash
unset ANTHROPIC_API_KEY
```

The developer then repeats the invite, this time with the access token.